Two colleagues at a publishing company share the same long-standing Claude Enterprise contract. Tomás codes with Claude in his terminal, and Aiko wants to do the same, but she isn't sure that her account allows it.

The answer depends on her seat type. Claude Code is the command line tool that gives access to Claude models in the terminal, and on older Enterprise plans only some seats include it. These plans come in two layouts:

- With Chat and Chat + Claude Code seats, Claude Code is available on Chat + Claude Code seats, which use usage-based billing.
- With Standard and Premium seats, Claude Code is available on Premium seats, which use seat-based billing.

Before installing anything, Aiko should confirm that she holds a Chat + Claude Code seat or a Premium seat. A Chat or Standard seat on an older Enterprise plan does not include Claude Code.